Lucía has just finished a server that gives a language model access to GitHub data and has never tested such a thing from start to finish.

The mcp-builder skill in Anthropic's anthropics/skills repository lays out a four-step workflow for evaluating an MCP server. First, she creates an XML file of `<qa_pair>` elements, each pairing a question with its answer:

```xml
<evaluation>
   <qa_pair>
      <question>Find the user who created the most issues in January 2024. What is their username?</question>
      <answer>alice_developer</answer>
   </qa_pair>
</evaluation>
```

Second, she installs dependencies and exports her key:

```bash
pip install -r scripts/requirements.txt
export ANTHROPIC_API_KEY=your_api_key
```

Third, she runs the harness against her server:

```bash
python scripts/evaluation.py \
  -t stdio \
  -c python \
  -a github_mcp_server.py \
  -e GITHUB_TOKEN=ghp_xxx \
  -o github_eval_report.md \
  my_evaluation.xml
```

Fourth, she reviews the report, which this command saves as `github_eval_report.md`.